`-keyout ca.key -out ca.crt` names the two files that you get when you create the certificate authority (CA) for the "Your own CA" option of a Claude Enterprise MCP tunnel. Run the full command in bash or zsh with OpenSSL 3, from a new, empty directory, and use the resulting CA for this tunnel only.

```bash
(umask 077; openssl req -x509 -newkey ec -pkeyopt ec_paramgen_curve:secp384r1 \
  -pkeyopt ec_param_enc:named_curve -nodes -sha384 -days 1825 -keyout ca.key -out ca.crt \
  -config <(printf '%s\n' '[req]' prompt=no distinguished_name=dn x509_extensions=ca \
    '[dn]' 'CN=MCP Tunnel CA' '[ca]' basicConstraints=critical,CA:TRUE,pathlen:0 \
    keyUsage=critical,keyCertSign,cRLSign subjectKeyIdentifier=hash))
```